**`write:plugins` scope for Set Plugin Installation Setting**

The `write:plugins` scope is what an Admin API key needs in order to call Set Plugin Installation Setting, the Plugins API endpoint at `POST /v1/organizations/plugins/{plugin_id}/installation_settings/{target}`. An Admin API key carrying this scope is the accepted credential for the endpoint, which sets an organization-owned Plugin's installation setting for the organization or for one RBAC Group. The Plugins API serves Claude Enterprise organizations only, excluding those with HIPAA readiness enabled, and is unavailable to Claude Console organizations.